When an alert fires at night, Jonas, a site reliability engineer, copies its details out of the monitoring stack and pastes them into a chat with Claude. The alert data lives in his company's own systems, and he wants it to reach an agent without him as the courier.

Claude Managed Agents supports custom tools, which are tools on the developer's own back end. Jonas can build one that receives the alert payload from the monitoring stack and sends it into a new session as a tool result. A session is an individual agent run, and reading tool results is a normal step of the agent loop: Claude reasons, calls a tool, reads the result and repeats. The agent therefore has the alert's contents to work from as it investigates.